Teacher-facing notes in the `k12-check-for-understanding` skill (Anthropic's anthropics/k12-teacher-skills repository) begin, for each item, with what each response reveals. A multiple-choice item gets one row per choice, and a constructed-response item gets its expected response types. Claude describes observable behavior, meaning what the student writes, draws or circles, and avoids inferential labels. The skill's example: "Adds the denominators as well as the numerators" is usable, while "doesn't understand fraction addition" is not.